# Reading the status and error code of a message thread failure

Message Threads (beta header `message-threads-2026-08-12`, sent on every request of a thread) let the Messages API keep a conversation on the server for a short time. A *create* request carries the full conversation with `"thread": {"type": "create"}`. A *continue* request carries only the new messages and names the previous response in `previous_message_id`. Failures specific to threads are told apart by the HTTP status and an `error_code`.

One code comes with a 404. `thread_not_found` means that the API can't continue the thread, and the response doesn't say why. The remedy is a *replay*: the client sends the whole conversation again in a new create request.

The other four codes come with a 400. `thread_fingerprint_mismatch` concerns the thread's fixed fields, such as a top-level `cache_control`; either keep those fields the same on every request or begin a new thread. `thread_unsupported_request` reports a feature that threads can't take. When `error.details.unsupported` is present, it names the feature, which you then remove or keep by sending the request without `thread`. A value that your code doesn't recognize calls for sending without `thread`. The remaining two, `thread_already_continued` and `thread_continue_in_flight`, concern a response `id` that another continue request has used or is using.

All five errors share one property. The API returns them before the model runs, so they use no tokens and leave the thread as it was.

The list of codes doesn't cover every 400. A continue request that omits `previous_message_id` is rejected with no `error_code` at all, and so is one that includes `system` or `tools`, which belong only in the create request.